Judging fit, ICP or positioning requires knowing what the seller's company sells and whom it sells to, while a plain lookup needs none of that and should skip loading it. The order for finding this information starts with the name, domains and summary in `Me.company`. An empty value leads to an Organization lookup for the company, followed by a web search, and as a last resort a single question to the user per session. The Common Room plugin's `watchlist` skill calls this information "company context".